**My team lives in Slack. Can we have Claude in a channel where everyone sees what it's doing, so it isn't tucked away in one person's chat?**

Claude Tag is built for that. It adds Claude to Slack channels as a teammate, and your whole team can see it, steer it, and hand work to it. Pick Claude Tag when an entire channel should be able to watch Claude's work and change its direction. Don't confuse it with connecting Slack through Connectors. A connector gives Claude access to your data, such as your Slack messages, whereas Claude Tag puts Claude to work in your team's Slack.